**Design note: a growing MCP conformance suite with stable SDK tiers**

SEP-1730 (SDK Tiering) ranks Model Context Protocol (MCP) SDKs by conformance results: Tier 1 requires a 100% pass rate and Tier 2 requires 80%. SEP-2484, a Process proposal created 2026-03-27 and now Final (a historical record of the accepted design), ties new conformance scenarios to the SEP lifecycle. A suite that keeps growing could move an SDK's percentage without warning, so the design includes safeguards.

**Thresholds stay put.** SEP-2484 leaves the tier definitions and thresholds of SEP-1730 unchanged. It strengthens the suite that those percentages are measured against.

**Assessments use a pinned release.** A tier assessment runs against a pinned conformance release version rather than the tip of the conformance repository. A check added to a SEP's scenario after `Final`, whether for an extra edge case or for a previously excluded requirement, lands on the main branch. It changes tier percentages only when the next tiering assessment adopts a newer conformance release. SDK maintainers therefore have a fixed target between tiering waves, and new checks never alter tier status retroactively.

**Contested tests are set aside.** An implementer who thinks that a merged test contradicts the specification opens an issue citing the text. After a conformance maintainer applies the `disputed` label, that test does not count toward tier percentages until the dispute is resolved.

**Coverage is machine-readable.** Each in-scope SEP's scenario comes with a traceability file that maps requirements to checks or exclusions. Its structured form lets tooling connect check failures to specification sections and lets the conformance CLI report coverage SEP by SEP.

**Other contributions stay open.** Scenarios that cover existing specification behavior, unconnected to a new SEP, are still welcome and are not required to carry a traceability file.